# The `/port-task-data` command

`/port-task-data` is the command you run in Claude Code, in the Claude Desktop app, to pick up a Cowork task with your context. It's the last of three steps:

1. Open the Cowork task and select **Download task data**.
2. Unzip the download and open the folder in Claude Code.
3. Run the command:

```
/port-task-data
```

Claude Code in the desktop app is where new tasks that run only on your computer belong, and this procedure brings a Cowork task along.